**Splitting a drag into separate press and release steps**

Some gestures need the left button held across more than one call. Claude's browser use tool (`browser_toolset_20260801`), which your application executes in its own browser, supports such custom drags with a pair of members: pressing and holding at a coordinate is `left_mouse_down`, and releasing at a coordinate is `left_mouse_up`. A plain move from a start point to an end point needs no splitting. The press at the `from` coordinate, the drag to the `target` coordinate and the release all happen inside one `left_click_drag` call.